# Before you edit IAM or KMS in a project that holds an EFS bucket

This briefing is for Google Cloud administrators whose project contains a Cloud Storage bucket used as customer-owned storage for Anthropic's Enterprise Frontier Safeguards (EFS, beta). Anthropic writes Sealed Safety Data to that bucket, and changes to its grants, roles or key can stop the writes.

## What each mistake takes to undo

- **Changing a grant or a setting.** Apply the setup again with the values used originally, and confirm that the plan destroys nothing.
- **Deleting a custom role.** Applying again won't recreate it. The fix is `gcloud iam roles undelete`, which you must run within 7 days.
- **Disabling a key version.** Turn it back on with `gcloud kms keys versions enable`. A version that is scheduled for destruction needs `restore` before that command.
- **Any other cause.** Your Anthropic account team handles it with you.

## The deadline to work to

The 7 days apply to the role alone. The data has less time: Anthropic retries a failed write, but the bucket must work again within about 46 hours of the request, with each workspace kept on it, or that data can be lost. By about 72 hours Anthropic stops retrying and deletes it, with no copy in Anthropic-managed storage. Repair the bucket as soon as you can.

## How you find out

After a change, check that new objects keep appearing under `slab/`, found at `<organization_id>/safeguards-data/slab/` in the bucket. An email might never come, and the bucket's status might not change. The Admin API field `status.healthy` can go on reading `true` for a broken bucket. Tell your Anthropic account team promptly about any failure you spot.